After switching on source references in a homework helper, a developer sees answers cut off at "According to the document, ". Her code prints only the first element of the reply.

With citations enabled in the Claude Messages API, the response's `content` holds multiple `text` blocks. A block stating a supported claim carries a `citations` list of source passages, while connecting words can sit in a block with no `citations` field:

```json
{
  "content": [
    {"type": "text", "text": "According to the document, "},
    {
      "type": "text",
      "text": "the grass is green",
      "citations": [{
        "type": "char_location",
        "cited_text": "The grass is green. ",
        "document_index": 0,
        "document_title": "Example Document",
        "start_char_index": 0,
        "end_char_index": 20
      }]
    }
  ]
}
```

To render the full answer, she loops over all blocks in order, joins their `text`, and attaches a footnote wherever `citations` is present. The loop must tolerate blocks that lack the field.